An enum member, a union variant or a field may be unknown to the current version of the Anthropic SDK for Java, and code in the SDK is not supposed to fail when it meets one. A pull request containing code that does fail in that situation gets an Important finding. The instruction to report it is in REVIEW.md, the review guide kept in anthropics/anthropic-sdk-java.